Staying aware of privacy regulation means watching five streams. Supervisory authorities (ICO, CNIL, FTC, state AGs and others) issue guidance. Fines, orders and settlements show what regulators are prioritizing. Legislatures pass new privacy laws and amend existing ones, and implementing regulations appear. Standards such as ISO 27001, SOC 2 and NIST frameworks are updated, as are sector-specific requirements. Rules on cross-border transfers shift through adequacy decisions, data localization requirements and updates to SCCs, one of the mechanisms for international transfers. Anthropic's Legal Productivity Plugin sets out this watch list in its compliance-check skill.